The Claude connector observability dashboard, which Anthropic released in public beta on June 8, 2026, includes adoption tracking for connectors published in Claude's directory. Connector owners can monitor three measures over time: active users, total tool calls and directory rank. Connectors are built on the Model Context Protocol (MCP), and these measures let their owners follow how a published connector is being adopted.